**Managed Agents text block, C# and Go, current syntax?**

*Need both. The snippets I saved set a type and don't build.*

Set the text and leave `Type` out. Your snippets predate Claude API version `2026-10-21`, whose SDKs removed the single-member enums behind `Type = BetaManagedAgentsTextBlockType.Text` in C# and `Type: anthropic.BetaManagedAgentsTextBlockTypeText` in Go. The beta text block is now written like this.

C# SDK v13:

```csharp
new BetaManagedAgentsTextBlock { Text = "Hello Claude!" };
```

Go SDK v2:

```go
anthropic.BetaManagedAgentsTextBlockParam{
	Text: "Hello Claude!",
}
```

In C# the constructor fills in `Type`. In Go the omitted field marshals as its one value, so the request JSON still carries it.